**No more copying lost deals by hand**

Every quarter, Leila, a CRM administrator for a logistics firm, filters the lost opportunities, copies the notes into a document and pastes chunks of it into a chat with Claude so the sales director can study the competition. It takes an afternoon.

Connecting the CRM to Claude replaces that routine. With a CRM such as HubSpot or Salesforce connected, Claude can pull closed-lost deals (opportunities that ended without a sale) automatically when it builds competitive battlecards, the per-competitor reference sheets that reps use during calls. Leila connects the company's CRM, and the director then simply asks Claude to pull closed-lost deals from the last 6 months where a given rival appears in the competitor field. Claude reads the deal notes for each competitor and reports the patterns it sees.